**Back in late 2024 I ran Claude batch jobs with a shared, cached prompt and the cache rarely seemed to get reused. Was that ever worked on?**

Yes. On January 10, 2025, Anthropic optimized support for prompt caching in the Message Batches API, the Claude API feature that processes large batches of messages asynchronously. The stated goal was to improve the cache hit rate, which is how often a request reuses cached prompt content. Your tests came before that date, so their results reflect the earlier behavior. Running the same batch again will give you a better measure than your 2024 numbers.